Deciding whether an event changes the investment thesis or is only noise is part of writing up a financial model update. The write-up is a single paragraph explaining what changed, why it changed and what that means for the stock. Alongside it come the question of keeping or changing the rating, a new price target and its methodology if the target has moved, and upside or downside against the current price. These requirements make up the Summary & Action step of the model-update skill in Anthropic's GitHub repository anthropics/financial-services.